A competitor has just made an announcement, and a product manager senses it matters without knowing what she should produce in response. She usually thinks things through in one place and assigns the work in another.

Anthropic recommends brainstorming with Claude Fable 5 directly in Claude Cowork. There the model can read the files she has shared and use the tools she has connected while they talk, so it can offer relevant suggestions. Anthropic says Claude Fable 5 notices gaps while an idea is still easy to change and shows directions the user hadn't considered. One opening Anthropic offers is: "Here's the announcement, tell me what changes for us, considering everything you know about my organization." If she then begins the task in the same conversation, Claude Fable 5 already carries the goal she settled on, the constraints she named, and the decisions she made along the way.